A property-management startup has an agent that talks to two outside services, one for maintenance tickets and one for calendars. Both tokens sit in the same store, and the developer is hunting for the field that says which token goes with which service name.

Claude Managed Agents (beta) pairs them by URL. The agent lists its Model Context Protocol (MCP) servers in `mcp_servers`, each with a `url`. The session references a vault, a registered collection of credentials, through `vault_ids`. For a server to be authenticated, the vault must hold a credential whose `mcp_server_url` refers to the same server as that `url`. Credential types include `static_bearer` and `mcp_oauth`.

So the developer sets each credential's `mcp_server_url` to the address declared for the ticket server or the calendar server. When a server has no matching credential, the platform still tries the connection, but unauthenticated.